# Troubleshooting the `/feature-dev` Workflow: Three Complaints and Their Answers

The Feature Development Plugin (`feature-dev`) for Claude Code runs a seven-phase workflow through the `/feature-dev` command. Its README, in the `anthropics/claude-plugins-official` repository, credits Sid Bidasaria as author, gives the version as 1.0.1, and answers three complaints in its troubleshooting guide.

**"The agents take too long."**
The plugin uses `code-explorer` agents to analyze existing code in Phase 2 and the `code-architect` agent to design architectures in Phase 4. According to the README, slowness in exploration or architecture agents is normal for large codebases. It adds that the agents run in parallel when possible, and that the thoroughness pays off in better understanding.

**"Phase 3 asks too many questions."**
Phase 3, Clarifying Questions, exists to fill gaps and resolve ambiguities. The README offers three remedies. Make the initial feature request more specific. Give context about constraints upfront. Say "whatever you think is best", but only where there is truly no preference.

**"Phase 4 gives too many architecture options."**
Here the README's first advice is to trust the recommendation, because it is based on codebase analysis. A user who is still unsure can ask for more explanation. When in doubt, the README says to pick the pragmatic option.

Two of the three answers give the user something to do: write a fuller request for Phase 3, or rely on the recommendation in Phase 4. The answer about slow agents is an explanation of expected behavior on large codebases rather than a fix.